**Shift+Up/Down and `/effort` costs behind gateways and cloud providers**

Shift+Up/Down, Claude Code's shortcut for changing effort, was extended to sessions behind a gateway in version 2.1.359 (January 5, 2027). There it worked with Opus 5.5, Sonnet 5.5, Haiku 5.5, Fable 5.1 and later versions of each. The same release added the cost of each `/effort` level on Bedrock, Vertex AI, Foundry and gateways.